An application that hands Claude an image or a document by pointing at a URL cannot use that approach on Amazon Bedrock's `bedrock-runtime` endpoint. Code that depends on the Files API for its input meets the same limit. The two fall under one heading among the features this endpoint lacks: input sources, meaning URL sources and the Files API.